**What did ChatAndBuild's CEO consider the hardest problems her company had to solve?**

Christel Buchanan, Founder and CEO of the no-code AI app platform ChatAndBuild, told Anthropic's case study that the company faced "three seemingly impossible challenges." One was enabling someone like a grandmother in rural Thailand to build sophisticated AI applications in her native language with the same power as a Stanford CS graduate. Another was creating AI agents that "don't just respond but actually learn, remember, and grow more valuable over time." The last was scale: supporting millions of what she called cognitive assets while maintaining safety and performance.